**Where each kind of file goes in a skill folder**

Executable code, such as Python or Bash, belongs in `scripts/`. Documentation meant to be loaded into context as needed goes in `references/`. Templates, icons, fonts and other files that end up in the output are kept in `assets/`. All three folders are optional bundled resources, and the one file a skill cannot do without is SKILL.md. This layout is the "Anatomy of a Skill" given by the skill-creator guide in Anthropic's financial-services repository.